**`protocol` on `ccr_agent_proxy_rule_created`**

`protocol` states the kind of connection that a Claude Code agent proxy rule applies to, a rule being what decides the handling of a session's matching outbound requests. The field is part of the `ccr_agent_proxy_rule_created` activity that the Compliance API returns from `GET /v1/compliance/activities`. It takes one of six values: `"http"`, `"mysql"`, `"postgres"`, `"ssh"`, `"tcp"` or `"unspecified"`.